Parsing each piece of a streamed search query as JSON does not work on the Claude Messages API. In Anthropic's example with Claude Opus 5.6, the first piece was an empty string and the second was `{"query`, and only the concatenation of all pieces produced `{"query": "weather NYC today"}`. The opening event offers no shortcut, since the `server_tool_use` block that represents the web search call begins with `"input":{}`. The pieces to collect are the `partial_json` values of that block's `input_json_delta` events.